**Why nothing is shut down until step four**

A Claude Enterprise MCP tunnel can be served by more than one install, where an install is a copy of the tunnel stack on a cluster (Helm) or a host (Docker Compose). Retiring one of them doesn't affect the tunnel's existence: the tunnel and its connectors stay in place. The procedure applies only while another install remains. For the last install, you remove the tunnel instead.

The removal has seven steps, and the first three stop nothing:

1. Record the fingerprints of the certificate authorities (CAs) that the tunnel's installs use.
2. Move the CA, which is needed only if a first Docker Compose host leaves while added hosts that use its certificate stay.
3. Test a remaining install.

The shutdown and cleanup come afterward, in this order:

4. Stop the departing install.
5. Revoke its tokens.
6. Revoke its CA if nothing else uses it.
7. Delete its credentials.

The early steps supply what the later ones depend on. Step 6 reads from the record made in step 1, because revoking a CA that an install still uses makes that install's requests fail immediately, until an Owner adds the CA again or you replace it.

Step 3 shows that another install can serve calls before the departing one goes away. A member of the organization finds the connector in their connector settings in claude.ai, clicks **Connect** to sign in, and asks Claude to use one of the connector's tools. The call is repeated until the `mcp-proxy` log of a remaining install shows `request completed` with status `200` or `202`. One situation permits skipping the test: calls already fail on every install.